**Which beta lets me compact on demand without losing Claude's earlier reasoning?** *Our own summarizer rewrites old turns, and Claude Opus 5.5 conversations break right after it runs.*

On-demand compaction is the Claude API beta `compact-2026-09-04`. It is one of the server-side compaction and context-management shapes that the preserved-thinking check honours.

That check ties each `thinking` block to the conversation that produced it and compares the conversation as you sent it. Client-side compaction like your summarizer rewrites earlier turns, so it loses the reasoning after the edit or fails the request. The API's own threshold compaction and context editing never count as edits. Without the `compact-2026-09-04` beta, keep-tail or background compaction has no natural append-only form, so you measure its cost and choose `"error"` or `"drop_block"` explicitly.